Searching CRM records for a lead, a contact or a company, pulling a sales report, or reviewing the timeline of a deal can be done from within a Claude chat when the data lives in Nutshell. The Claude marketplace carries a listing for this purpose, named Nutshell CRM, which connects Claude to the user's own Nutshell account (CRM stands for customer relationship management).